**Which tools did Airtree hook up to Claude Cowork?**

Airtree connected Claude Cowork to most of the tools its team depends on each day. Partner Jackie Vullinghs named nine of them: Notion, Slack, Google Drive, Affinity, Gmail, Granola, Harmonic, Canva and Webflow. Asked by Anthropic about the biggest win, Vullinghs said the largest gains came from making it easy to surface information that had previously been siloed across those systems. That answers the problem Vullinghs described from before the rollout, when the venture firm had the information it needed but found it scattered over many tools.